**Self-check: four exercises on Claude Opus 4.8 developer tooling, with answers**

**Exercise 1.** An agent must fill in forms entirely inside webpages, and another must use computer use. Which identifiers apply on Claude Opus 4.8?

*Answer.* For tasks inside webpages, the browser use tool `browser_toolset_20260801` is supported. Computer use is available through the `computer_toolset_20260801` toolset and through the `computer_20251124` tool version.

**Exercise 2.** Under a conservative review prompt, a Claude Opus 4.8 code reviewer shows higher precision (more of its reports are real bugs) and lower recall (fewer of the real bugs are reported). Has it become worse at finding bugs?

*Answer.* Likely not. In internal evals, Claude Opus 4.8 has higher recall and higher precision than prior models. A conservative prompt can leave the depth of investigation unchanged while fewer investigations become reported findings, especially for lower-severity bugs.

**Exercise 3.** A prompt asks Claude Opus 4.8 to report everything it finds. What lets a later filter order the results?

*Answer.* Labels on each finding, requested like this:

```text
For each finding, include your confidence level and an estimated severity so a downstream filter can rank them.
```

**Exercise 4.** A reviewer runs in one pass and Claude Opus 4.8 has to filter for itself. The draft prompt says "report important bugs." Improve it.

*Answer.* "Important" is a qualitative term, so replace it with a concrete threshold. Ask for any bug that could cause incorrect behavior, a test failure or a misleading result, and allow only nits, such as pure style or naming preferences, to be left out.